Needing OAuth, MCP events, or the `--transport` flag of `claude mcp add` settles the transport question for a remote Model Context Protocol (MCP) server in Claude Code: choose HTTP over WebSocket. When none of those three needs applies and you want a connection that stays open and carries traffic in both directions, Claude Code supports that too. The option that provides this persistent bidirectional link is the remote WebSocket server, whose authentication is header-only.